Legacy ZDR combined with self-hosted Managed Agents is the single case in which zero data retention (ZDR) eligibility applies to Claude Managed Agents vaults. Vaults, which are in beta, let you register an end user's third-party credentials once and reference them by ID at session creation. Outside that self-hosted Legacy ZDR case, their zero data retention status is "Not eligible."